**Nightly job: summarize a pile of support tickets with Claude, and nobody reads the results until morning. Which tier fits?**

Batch fits. Anthropic offers three service tiers on the Claude API, namely Standard, Priority Tier and Batch, and Batch is the one best suited to asynchronous workflows. It makes sense in two situations: when the work can wait for its results, as your overnight summaries can, and when the work benefits from running outside your normal capacity. By comparison, Standard is the default tier for everyday use cases, and Priority Tier is limited to organizations that already hold a capacity commitment. Keep in mind that service tiers are a legacy feature of the Claude API.